A machine running Ubuntu or Debian, whether its processor architecture is x64 or arm64, matches the platforms that Anthropic listed for its Linux desktop app on June 30, 2026. Those two distributions and two architectures are the ones named for the beta of Claude Desktop, the app that brings chat, Claude Cowork, and Claude Code together and installs through Anthropic's apt repository.